slack_data_bot is an applied cookbook for Claude Managed Agents that wraps the data analyst agent (the one that turns a CSV into a narrative HTML report with charts) in a Slack bot. A user @mentions the bot with a CSV, and replies continue the session. The cookbook demonstrates three things: treating sessions as conversations, using one's own app as the interface, and resuming sessions. The launch-your-agent example bank suggests it for founders productizing an agent inside a chat surface.